A support manager's refund playbook for agents has grown a sub-procedure for disputed card payments. It belongs with refunds, yet it is substantial enough to be used separately. Her engineer wonders whether it has to be moved out to a top-level folder.

It can stay where it is. SEP-2640, the Model Context Protocol (MCP) Skills Extension (created 2026-04-23, status Final), allows skills to nest. A skill is a directory containing a `SKILL.md`, and a `SKILL.md` MAY appear in a descendant directory of another skill. The nested skill follows the same rules as any other: its directory name is its `name`, and the enclosing skill's path becomes part of its organizational prefix.

```
skill://acme/billing/refunds/SKILL.md
skill://acme/billing/refunds/chargebacks/SKILL.md
```

The second skill must declare `name: chargebacks`, and its prefix is `acme/billing/refunds`. Activating it needs fresh, explicit user consent, separate from the approval of `refunds`.